Two weeks after a security scan, Hana finally has time to fix what it found in her team's mobile backend. Dozens of commits have landed since then, and she wonders whether the report is now useless and whether she has to spend tokens on another scan.

The Claude Security plugin for Claude Code lets her patch from an older report, with one condition: the commit that was scanned must be in her current history. New commits alone don't disqualify the report. She can see which commit the scan covered in the revision stamp, the file `CLAUDE-SECURITY-REVISION-<commit>.json` in the report's `CLAUDE-SECURITY-<timestamp>/` directory.

If that commit is in her history, she picks **Suggest patches** from the `/claude-security` menu as usual and chooses her findings. If it isn't there, the old report can't be used for patches, and she should take the fresh scan that the plugin offers.